# Worked example: sharpening a search in Claude's Microsoft 365 connector

Priya has connected her work account to Claude through the Microsoft 365 connector, which searches SharePoint, OneDrive, Outlook, and Teams on her behalf. She asks, "Tell me everything about the product launch, who disagreed with the plan, and what the budget file says." The answer is partial and omits the budget file.

Four adjustments help when results are incomplete or miss what was expected, and Priya uses all of them. She breaks the complex request into simpler questions. She states more specifically what she needs. She adds locations and date ranges. She quotes exact phrases from the content. Her new requests read:

* "Summarize Outlook emails from March 1 to March 31 about the product launch date."
* "Find Teams channel messages from March that contain the phrase 'revised launch plan'."

The budget file is a separate problem: a known document that wasn't found. Priya searches by its exact filename, and because she has a work or school account, she also names the SharePoint site:

* "Find Launch-Budget-v3.xlsx in the Marketing SharePoint site."

Claude still returns nothing. Priya remembers that a colleague uploaded the workbook only minutes earlier. Newly uploaded documents can take time to be indexed, so she waits and sends the same request again later.

A person with a personal Microsoft account could use the filename search and the four adjustments in Outlook and OneDrive. The SharePoint and Teams requests need a work or school account.